# Plugins in Claude Tag

A connector gives Claude Tag a credential for a tool so that Claude can act in it from Slack, but a credential includes no guidance on using the tool. Plugins fill that gap. A plugin is a packaged set of skills, and skills are reusable instructions for working with a specific tool or following a specific process. A plugin belongs wherever its connector applies, so that access and directions arrive together.

## Where plugins come from

Anthropic provides plugins for common tools and processes. An organization can also add its own from a skills repository, and packaging skills as a plugin is how Claude is given organization-wide skills.

## Available and active are different states

Placing a plugin in the organization's library on claude.ai makes it available to Claude and does nothing more. It becomes active only in the places where it is added in Claude Tag. Once it is added, sessions in the covered channels pick it up automatically.

Two routes tie a plugin closely to the access it describes. On a bundle's page, choosing **Add** and then **Plugin** under **What's in it** makes the plugin apply wherever the bundle applies; a bundle groups items like domains and plugins and lists the places it covers. Alternatively, when a connect form shows a checkbox for including the service's plugin, leaving it selected adds the plugin together with the credential.

## Updating skills

Claude cannot publish a new version of a skill from within a Slack thread. A team that works out a better procedure in conversation needs the update to be made in admin settings.